An application security engineer has left a payments startup, and the projects she owned, some archived and some never shared, need a new owner. Her teammate Karim can already triage findings across the workspace but cannot reassign anything.

The relevant control is the Claude Security "Manage all projects" setting. It decides whether members who have "Triage all projects" may also manage every project in their workspace, including archived projects and projects not shared with them, and change any project's owner. It applies to members who hold "Triage all projects", as Karim does.

To confirm that the setting was changed, he can call the Claude Compliance API at `GET /v1/compliance/activities` and look in the `updates` array of `ClaudeOrganizationSettingsUpdated` activities:

```json
{
  "type": "claude_security_manage_all_projects_enabled",
  "previous_value": false,
  "current_value": true
}
```